A user who supplies a benchmark bond for a relative value analysis in the LSEG Financial Analytics Plugin receives a side-by-side comparison in the final report. With or without a benchmark, the user gets an assessment of whether the bond is rich or cheap, a scenario P&L table, a summary table for the bond, and its spread split into G-spread, credit spread and residual. These contents are set by the synthesis step of the `/analyze-bond-rv` command.